Suppose a member of an older Claude Enterprise plan holds a Chat or Standard seat and wants to work in Claude Code, the terminal tool for Claude models. That person needs a Chat + Claude Code seat or a Premium seat, depending on which pair of seat types the plan uses. An Owner can either buy such a seat or reassign an existing one, and both actions are done in Organization settings > Organization.